**Q: I assume the webhook demos for self-hosted Managed Agents need a different environment from the Docker poller demos. Is that right, and why?**

That's right. The five webhook-started variants of the Claude Managed Agents self-hosted sandbox demos, in Anthropic's claude-quickstarts repository, share one agent and one self-hosted environment among themselves. Both are created from the `webhook-demo/` directory with this command:

```
ant apply .
```

This environment is separate from the poller demos' environment because an environment is one queue. A poller (a host process that claims sessions from the queue) and a webhook handler attached to the same queue would compete for its sessions.